Can a Claude Managed Agents (beta) session see `/workspace/frontend` and `/workspace/backend` together, each from a different GitHub repository? It can. Give every repository a separate array containing `'type' => 'github_repository'` plus a `url`, a `mount_path` and an `authorization_token` of its own. With `$frontend` and `$backend` as two such arrays in the Anthropic PHP SDK, both go into the `resources` argument:

```php
$session = $client->beta->sessions->create(
    agent: $agent->id,
    environmentID: $environment->id,
    asyncTools: ['type' => 'enabled'],
    vaultIDs: [$vault->id],
    resources: [$frontend, $backend],
);
```